**When I audit an eval for a Claude app, does my job end at pointing out problems? I assume fixes mean a rebuild.**

Many findings need only a small change, and in those cases you should offer the fix and make it, going beyond a flag in the report. Typical small fixes are adding a `status` field, pinning a seed, normalising values before comparing them, randomising A/B, and re-drawing the train/test split.

Take the last one as an example. If the train and test means at baseline don't agree within noise, re-draw the split at random, stratified by `tags[0]`, before the first round of iterating against the eval. That is a small edit, far short of a rebuild.